**Keep, copy or delete: secret material in self-hosted Claude Managed Agents on Kubernetes**

Installing self-hosted Claude Managed Agents on Kubernetes produces several passwords and keys. This guide shows where each is stored in the cluster and what to do with the local copy.

| Item | Origin | Stored in |
|---|---|---|
| `PGPASSWORD` | Database password | Secret `cma-server-db` |
| `CMA_SERVER__API_KEY` | `openssl rand -hex 32` | Secret `cma-server-keys` |
| `CMA_STORE__CREDENTIALS_ENCRYPTION_KEY` | `openssl rand -base64 32` | Secret `cma-server-keys` |
| `ANTHROPIC_API_KEY` | Your Claude API key | Secret `cma-server-upstream` |
| Dispatcher certificate and key | `openssl req -x509` | TLS Secret `cma-dispatcher-tls` |
| Certificate as `ca.crt` | Same certificate | ConfigMap `cma-dispatcher-ca` |

The first four rows live in the server's namespace, `cma-server`. The last two live in `cma`, the namespace for the sandbox pods and the dispatcher that assigns them to sessions.

**Copy outside the cluster:** the credentials encryption key. The server uses it to encrypt the credentials it stores, so restoring the database requires it.

**Delete after creating the server's Secrets:** `secrets.env`, the temporary file with mode 600 that held the database password and the Claude API key. The password remains available in `cma-server-db`.

**Delete after creating the TLS objects:** `tls.key`, the dispatcher's private key file on your machine. The matching certificate is the one that the dispatcher serves and the sandboxes trust. It has an EC P-384 key, a lifetime of 825 days and the common name `cma-dispatcher.cma.svc`. Its subject alternative names are `cma-dispatcher.cma.svc` and `cma-dispatcher.cma.svc.cluster.local`.